**Four sticky notes in the wrong order**

A ferry operator's project coordinator has four tasks on the wall for a new bot that answers timetable questions. Nobody has told her which task comes first, so she has assigned them all at once.

Account setup for Claude Models on Google Cloud (Anthropic managed) follows a set order:

1. Subscribe in Google Cloud Marketplace.
2. Enable two services on the project: `claude.googleapis.com` and `anthropic-managed-claude.cloudpartnerservices.goog`.
3. Set up the Anthropic organization, starting from **Activate** on the Claude page in the Google Cloud console.
4. Open the Claude Console and copy the workspace ID, which every caller needs.

When the operator later adds a project for its freight service, the first note comes off the wall. An additional project starts from step 2 and repeats steps 2 through 4 in that project.